For an agent to recall in a later session what a customer told it earlier, Claude Managed Agents offers memory stores, created with `memory_stores.create` and attached through `resources`, where each attachment can carry its own `instructions`. A shopping agent in anthropics/claude-cookbooks demonstrates this, pairing a read-write store for each customer with a read-only store for the whole brand. The application itself can also inspect the memories and seed them. The tutorial containing this agent is `CMA_remember_user_preferences.ipynb`.